**The zoom-mcp skill's advice for weak search results**

The zoom-mcp skill in the partner-built Zoom plugin for Claude offers three responses when meeting searches on the Zoom MCP server return sparse or low-quality results. It advises enabling Smart Recording and Meeting Summary, which are Zoom AI Companion features. It also suggests widening the date window. Finally, it says to fall back to `recordings_list` if the user is really asking for post-meeting recording content.